"No silent supplement" is a guardrail in the `/claim-chart` skill, part of the litigation-legal plugin in Anthropic's claude-for-legal repository. It says that thin evidence is marked `needs-evidence` or `gap` and is not extrapolated. Claude is told not to close a gap with web search, training data or "how these cases usually go." A companion guardrail on decision posture covers uncertainty about whether an element is met: Claude should flag rather than decide, with `partial` telling the attorney what part is missing.